**Q: Where do I pass the fallback credit token in Managed Agents?**

Nowhere, because Managed Agents doesn't offer it. Fallback credit is available only on the Messages API, where it's in beta behind `fallback-credit-2026-07-01`. There, a refused request returns a token in `stop_details`, and a retry on another Claude model sends it as `fallback_credit_token` to avoid paying the cache write price twice for one conversation.

When a turn is refused in Managed Agents, you handle that refused turn separately, without fallback credit. If your application uses both products, the token logic belongs only in the code paths that call the Messages API.